**A green checkmark over an incomplete flower order**

A wholesale florist's app compares price lists from forty growers and shows a green checkmark when the job finishes. One morning the comparison lacks two growers, yet the checkmark is there.

The app uses dynamic workflows in Claude Managed Agents (beta), where an agent writes a program, called a workflow, that runs many agents. A workflow run that ends `completed` can still contain failed agents, because the program may handle a failure and carry on instead of ending the run. The status alone therefore doesn't prove that every grower was read.

The fix is to tell the session's agent to report what failed:

```text
After each run, list every agent that failed and which price list it covered.
```

The developer can also guide how a run splits the work and what it does when an agent fails.